Running `helm upgrade` or `helm install` too early leaves a new self-hosted Claude Managed Agents server pod unable to start on Kubernetes, because the model gateway key that its settings name isn't stored yet. Store the key first. Its name must match the variable in the `env` line of `inference.credentials`, use capital letters, digits and underscores, and avoid names that the chart or server already uses, like `HTTPS_PROXY`. The place to store it is the `cma-server-upstream` Secret, which is named differently if your server values file has `earlierNames: true`.